The AI assistant panel is one of three ways to use Claude in Slack, the integration Anthropic announced on October 1, 2025 (the other two are direct messages and thread participation). A user opens it by clicking the Claude icon in Slack's AI assistant header, which works from any channel. The panel gives access to Claude without interrupting the conversations going on in that channel.